`disabled_reason` records why a Claude Managed Agents webhook endpoint was auto-disabled, that is, switched off automatically. Three triggers set it: the endpoint answered with a `3xx` response, its URL resolved to a non-public IP address at connect time, or deliveries failed continuously for a sustained period. Each of the three can be reversed from the Console. Reversal restores delivery going forward only, because events emitted while the endpoint was disabled are not replayed.